# Architecture Memo: Storing Chat Turns One Row at a Time with the Go SDK

**Proposal.** A chat backend built on the Anthropic Go SDK keeps each conversation turn and each tool definition in its own database row as JSON, then reassembles them into a request for the Claude API.

**Writing rows.** This half is safe. Parameter types, the ones with `Param` in the name such as `MessageNewParams` and `ToolUnionParam`, exist for outgoing requests and marshal correctly. A tool row comes from a union value in which exactly one `Of`-prefixed variant is non-zero, and that variant is what gets serialized:

```go
tool := anthropic.ToolUnionParam{
	OfBashTool20250124: &anthropic.ToolBash20250124Param{
		Type: "bash_20250124",
		Name: "bash",
	},
}
b, err := json.Marshal(tool)
```

**Reading rows.** Round trips are not fully supported. Decoding into a parameter struct and encoding again can discard undefined keys, unrecognized variants of most unions, and explicit `null` on fields other than `param.Opt[T]`, and no error signals it.

For a complete `MessageNewParams`, the remedy has two parts. `UnmarshalJSON` makes the fields readable, and `param.SetJSON` (SDK v1.20.0 or later) attaches the original bytes, which are then sent instead of the body fields even if code edits one.

Our rows are different. A single `MessageParam` or `ToolUnionParam` is itself a union, and if `UnmarshalJSON` fills one of its variants, the SDK sends that variant and not the raw JSON. The loader therefore attaches the bytes without decoding first:

```go
var restored anthropic.ToolUnionParam
param.SetJSON(b, &restored)
```

**Decision.** Per-row loaders call only `param.SetJSON`. Loaders for whole requests make both calls.